**Handover memo: the keys and certificates that our Claude Managed Agents server refers to**

To the incoming operator: our self-hosted Claude Managed Agents server points to several pieces of key material. They are easy to confuse, so here is what each setting is for.

*The signing key.* This private key signs agent tokens, and the server allows exactly one location for it. Ours is in AWS KMS, so `agent_identity.kms_key.provider` is `aws_kms` and `agent_identity.kms_key.key` holds the key's ARN. The `key` field is required once a provider is set. With `gcp_kms`, it would hold the resource name of one key version. The two alternatives are `agent_identity.key_file`, the path of a PEM private key, and `agent_identity.key_secret`, the name of a secret-manager secret that contains one. If you move to `key_secret`, write the name without `secret_store.prefix` and remove the `kms_key` settings.

*Extra public keys.* `agent_identity.published_key_files` holds paths of additional PEM public keys for the key set, and it comes into play when the signing key is rotated. A listed key is not thereby used for signing. Editing the list also changes nothing on our web host until someone gives it to `export-issuer` and republishes the files.

*The gateway key.* Sandboxes reach public hosts through the egress gateway, which we run with `egress.gateway_enabled: true`. The file at `egress.gateway_key_file` contains the key that the gateway presents to the server.

*The gateway CA certificate.* `egress.ca_cert_file` is the path of the PEM certificate of the gateway's certificate authority.

Both gateway paths are required. So is a third setting that is not a file: `egress.gateway_proxy_address`, the `host:port` that sandboxes use for the gateway's proxy port.